Looking up the package documentation for Anthropic's Go client for the Claude API leads to `pkg.go.dev/github.com/anthropics/anthropic-sdk-go/v2`. A developer who has found a bug in the Anthropic Go SDK, wants to propose an improvement or still has a question uses a different site. Those go into a GitHub issue, filed on the repository `github.com/anthropics/anthropic-sdk-go`.